**Where to place the recorder when thinking blocks fail**

Before debugging invalidated `thinking` blocks on the Claude API, decide where the evidence comes from. Dumping message objects from the ORM is convenient, yet a capture rebuilt from the app's own objects conceals the re-serialization that the preserved-thinking check detects when it compares the history preceding a replayed block. The recording needs to hold the requests that were really sent, which means an HTTP-layer capture.